**Does an agent in Claude Managed Agents get second opinions from another model? If so, where does the advice come out?**

It can. Claude Managed Agents (CMA) sessions support an advisor, a second model that the agent consults. You turn it on in the agent's `multiagent` block, where the `advisor` member takes this value:

```
{"type": "enabled", "model": ...}
```

Fill in `model` with the advisor model. No tool definition is involved, so nothing gets added to the agent's tools for it.

The output path differs from the Claude API advisor tool as well. A CMA session delivers the advice as thread events on the session's event stream. Code that searches for `advisor_tool_result` blocks will find none there and should read the event stream instead.